# Worked example: five minutes in the life of a cached `tools/list` result

This example follows a client and server that implement Model Context Protocol (MCP) version 2026-07-28. The server advertises `listChanged: true` in its capabilities and also sends `ttlMs`, the time-to-live hint in milliseconds. MCP permits that pairing: the TTL spares the client refetches between notifications, and a notification acts as an immediate invalidation signal.

**Minute 0.** The client calls `tools/list` and receives `{ tools: [...], ttlMs: 300000 }`. It records its local arrival time as `t_received`. A positive value means the client SHOULD treat the result as fresh for that many milliseconds, here 5 minutes. The test is:

```
now < t_received + ttlMs
```

**Minute 2.** The tool list is needed. The test passes, so the cached copy is used.

**Minute 5.** The list is needed again, but the TTL has expired. The entry is stale, and the client SHOULD re-fetch on this access. The new response restarts the clock.

**Shortly after.** The server's tools change well before the new TTL ends. This is allowed, because `ttlMs` is a freshness hint and promises nothing about how long the data stays the same. The server sends `notifications/tools/list_changed`, which invalidates the cached list although time remains on it, and the client calls `tools/list` again.

**Variations.** Had the server sent `ttlMs: 0`, the response SHOULD count as stale on arrival, and the client MAY re-fetch every time it needs the list. Servers MUST never send a value below 0. Had the server omitted `listChanged: true`, which it MAY do, the client would rely entirely on TTL-based freshness.